**`claude_desktop_config.json`**

`claude_desktop_config.json` is the JSON file that tells Claude Desktop which local Model Context Protocol (MCP) servers to start automatically when the app launches and how to connect to them. Its location depends on the operating system:

- macOS: `~/Library/Application Support/Claude/claude_desktop_config.json`
- Windows: `%APPDATA%\Claude\claude_desktop_config.json`
- Linux: `~/.config/Claude/claude_desktop_config.json`

The file name is the same on all three platforms, and in each case it sits in a folder named `Claude`.